The `login_scopes` list is tied to the `audiences` list in the same issuer entry, the identity provider's block under `auth.issuers` on a self-hosted Claude Managed Agents server. `audiences` holds the values that a token's `aud` claim can carry. `login_scopes` names the scopes that the provider needs before it issues a terminal login token with one of those values.

```yaml
audiences: [api://cma-server]
login_scopes: [openid, cma-server.access]
```

In this example, the two scopes should lead the provider to issue a token whose `aud` is `api://cma-server`.